# Code review: setup notes for two `rm` environment variables

A pull request adds team setup notes for Claude Code. The author works on an external drive on macOS and also uses the VS Code extension.

**Submitted launch snippet**

```bash
export CLAUDE_CODE_DISABLE_MOUNTED_DRIVE_RM_PROMPT=1
claude
```

*Reviewer:* This is right. The variable is set to `1` in the shell and Claude Code starts from that shell, which turns off the prompt reading `Dangerous rm operation on mounted drive path`. Please state the scope: the prompt stops for a whole drive such as `/Volumes/USB`, along with the other listed mounted drive paths. Your example holds too. With `Bash(rm *)` allowed, Manual mode on, and `/Volumes/USB` as the working directory, `rm -rf build` goes through unprompted.

**Submitted sentence:** "After this, `rm` never prompts on a drive."

*Reviewer:* Remove it. `/mnt` itself and the working directory itself remain critical paths, locations whose removal Claude Code treats as dangerous. In Manual mode with an `rm` allow rule, `rm -rf` on either prompts, and the user approves to let it run. Targets with a `*` or outside the working directories can prompt as well.

**Submitted sentence:** "Put `CLAUDE_CODE_DISABLE_DANGEROUS_RM_TIMEOUT` in the Claude Code settings file."

*Reviewer:* Wrong location. For the extension's chat panel, it goes under `claudeCode.environmentVariables` in VS Code's own user `settings.json`, followed by a new conversation:

```json
{
  "claudeCode.environmentVariables": [
    { "name": "CLAUDE_CODE_DISABLE_DANGEROUS_RM_TIMEOUT", "value": "1" }
  ]
}
```

Add that the panel then asks the user in `bypassPermissions` mode, and that the classifier model decides in `auto` mode.